Every time an analyst joins her team, an IT lead at a retail company copies a Google Cloud credentials file onto the new laptop so that Claude Desktop on 3P can run inference. She would rather have people log in with their Google accounts.

The `inferenceVertexOAuthClientId` key does this. Shown in the app as "Google OAuth client ID", it is a string, available since version 1.2581.0, that takes the ID of a Desktop-app OAuth client. Setting it enables Sign in with Google in place of a credentials file.

```json
{ "inferenceVertexOAuthClientId": "<Desktop-app OAuth client ID>" }
```

Where she sets it matters. From an MDM profile, the local configuration file or the Enterprise Admin Console, it needs no approval. Delivered by a bootstrap server, it waits for user approval unless machine-scoped device management set that server's address; `trustBootstrapDelivery` overrides that default.